An organization owner in Claude for Government will not find single sign-on or the SCIM provisioning connection in the organization admin portal. These are tenant-level configuration. The same holds for the routing rules that put people into an organization, which tenant administrators manage. All of them live in the tenant portal, on its Identity and access page.